**Advisor tool: which model writes the output?**

*I assumed that with the Claude API advisor tool the big model drafts the answer and the small one just tidies it up. Have I got that right?*

It's the other way around. The advisor tool (beta, server-side) involves two models: the executor, which is faster and lower-cost, and the advisor, which is the higher-intelligence one. Most of the tokens are generated by the executor. The advisor is consulted for planning and hands back strategic guidance in the middle of generation. As an example, with `claude-haiku-4-5` as executor and `claude-opus-5-5` as advisor, the bulk of the generation comes from `claude-haiku-4-5`, while `claude-opus-5-5` contributes the planning advice.